Some batch jobs produce more than 128,000 tokens in a single turn, and those jobs shouldn't move to Claude Opus 5.6. If such a job runs today on Claude Sonnet 5, Claude Sonnet 5.5, or Claude Opus 4.6, 4.7, 4.8, 5 or 5.5, leave it there. Those models allow a batch `max_tokens` of up to 300,000 through extended batch output, which is unavailable on Claude Opus 5.6. The beta header that turns it on is `output-300k-2026-03-24`.